Model selection for agents in a Claude Code dynamic workflow follows the order Claude Code applies to subagents. Within that order, a model the workflow script names for a stage is treated as the per-invocation model. An agent with no model assigned from any other place runs on your session's model. When an `availableModels` allowlist blocks the model a script asks for, that agent runs on a substituted model, chosen under the substitution rules that govern subagents.